The following command is the last step when mounting a private certificate authority's certificate in a Docker Compose install of self-hosted Claude Managed Agents:

```bash
docker compose up -d --force-recreate cma-server
```

Run it in a terminal with no `ANTHROPIC_`, `CMA_`, `SSL_CERT_`, or proxy variables set. Use the same `COMPOSE_FILE` value or `-f` options that started the stack.